To mark where one step of a function ends and the next begins, code in the Anthropic SDK for Python uses one blank line, not a comment, whenever the blank line does the job. Typical steps are guard clauses, setup, the call and the handling of its result. No gap goes between a `return` and the lines that produce its value:

```python
delay = min(INITIAL_RETRY_DELAY * 2**attempt, MAX_RETRY_DELAY)
jitter = 1 - 0.25 * random()
return delay * jitter
```

Short, single-purpose bodies are left packed. The rule is titled "One blank line between conceptual blocks" in the repository's `CLAUDE.md` guide.